**Migration note: what changes for Resumable Messages between Amazon Bedrock and bedrock-runtime**

A service that writes long manuals relies on Resumable Messages, the beta feature in which a long Claude response pauses with a resumption token and continues in a later request. The service is moving from Amazon Bedrock to Amazon Bedrock (bedrock-runtime). The two offerings have separate model lists for this beta, ten models and eleven models.

**What carries over.** Nine models are listed on both: Claude Fable 5.1, Claude Fable 5, Claude Mythos 5.1, Claude Opus 5.5, Claude Opus 5, Claude Opus 4.8, Claude Sonnet 5.5, Claude Sonnet 5 and Claude Haiku 5.5. Claude Mythos 5.1 is the only Claude Mythos version in this shared group.

**What is lost.** Claude Mythos 5 is the tenth model on Amazon Bedrock's Messages API list, and bedrock-runtime doesn't list it. Claude Platform on AWS doesn't either, so Amazon Bedrock is the only AWS option that pairs Claude Mythos 5 with Resumable Messages. A job on that model either stays on Amazon Bedrock or changes to a listed model such as Claude Mythos 5.1.

**What is gained.** Claude Fable 5.2 and Claude Mythos 5.2 join the nine shared models to make the eleven on bedrock-runtime.

**What is newly restricted.** On bedrock-runtime, the feature is available through InvokeModel only. Converse isn't supported, so the migrated code has to call InvokeModel. This restriction is noted for bedrock-runtime and isn't noted for Amazon Bedrock.

**What stays restricted.** AWS GovCloud is excluded before and after the move, because neither offering provides Resumable Messages there.